If you run a headless agent on the Claude Agent SDK and want a hard deny for each tool call that would otherwise prompt, you need a mode in which Claude Code rejects those calls itself and skips your `canUseTool` approval callback. That mode is `dontAsk`. Keep in mind that an installed mod remains able to approve some of the calls that would have prompted. In TypeScript:

```typescript
import { query } from "@anthropic-ai/claude-agent-sdk";

const q = query({
  prompt: "Help me refactor this code",
  options: { permissionMode: "dontAsk" }
});
```